**Why stray output breaks a Ruby MCP server on STDIO**

Corrupted JSON-RPC messages and a broken server are the result when a Model Context Protocol server running over STDIO (standard input and output) writes its own text to stdout. In Ruby, two everyday methods target stdout unless told otherwise, so a quick debug message is enough to cause the damage. Those methods are `puts` and `print`, and a STDIO-based Ruby MCP server should never call either of them.